**Pairing session: cache diagnostics that send nothing on the first turn (Claude Go SDK)**

Two developers were looking at a Go chat loop that calls Claude Opus 5.6 (`claude-opus-5-6`) through the Claude API with prompt caching. Ren had added cache diagnostics, which work by sending the `Diagnostics` field on every turn of a conversation. His first request contained this line:

```go
Diagnostics: anthropic.DiagnosticsParam{},
```

"There is no earlier message yet, so I left the struct empty," Ren said.

Ada pointed out that an empty `anthropic.DiagnosticsParam{}` sends nothing at all, so his opening request carried no diagnostics. The first turn has to state the missing ID as an explicit null:

```go
Diagnostics: anthropic.DiagnosticsParam{PreviousMessageID: param.Null[string]()},
```

Ren asked where `param` came from. It is a package inside the SDK, imported as `github.com/anthropics/anthropic-sdk-go/v2/packages/param`.

"And from the second turn on?"

Ada had him keep the last response in a variable named `previous` and pass its ID, wrapped in `anthropic.String`:

```go
Diagnostics: anthropic.DiagnosticsParam{PreviousMessageID: anthropic.String(previous.ID)},
```

The variable has to be updated after each call, because every later turn names the response that came just before it.

Ren's last question was how to see whether the cache was being hit. Ada added one print statement for the two usage counters that verify caching on any response:

```go
fmt.Println(resp.Usage.CacheCreationInputTokens, resp.Usage.CacheReadInputTokens)
```